A solo developer selling an interior-design mood-board tool is writing the screen that customers see after a failed link. He plans to hide technical codes and wonders whether customers will ever know them.

In one case they already do. The tool uses linked billing, a Claude Platform beta that connects a customer's Claude organization to one of the app's user profiles. Suppose the organization is already connected through another of his profiles, and `user_profile_already_linked` arrives on the redirect URI with a description starting `This organization already has an active connection`. By then, `auth.claude.com` has asked the person to contact the developer with this error code.

For that case, his screen should show the same code and a way to reach him. His support notes should start with a search of the User profiles page for another **Linked** profile of that customer.